**I approved the mcp-remote sign-in for my Claude Desktop SSH session, then the browser landed on a localhost page that won't load. Did it fail?**

No, ignore that load error and copy the full `http://localhost:` URL. The remaining steps apply to a Linux remote machine and a server entry that runs `mcp-remote` without an `env` block.

Leave the server's command running in the first remote terminal. In a second terminal on the remote machine, run:

```bash
read -r url && printf 'url = "%s"\n' "$url" | curl --noproxy localhost -K -
```

It shows no prompt. Paste the URL and press **Enter**. When the output includes `Authorization successful!`, press `Ctrl+C` in the first terminal. Finally, enter `/mcp` in Desktop's prompt box and select **Reconnect** in the server's row.